A developer maintains a travel-booking assistant whose prompts were written two model generations ago. She has collected tips from forum posts and cannot tell which still hold for the Claude model she now calls.

Anthropic's "Prompting best practices" page on Claude Platform is the reference for this. It covers prompt engineering for current Claude models, including Claude 4.6 and later models and Claude Haiku 4.5, in three parts:

1. **Model-specific guidance:** where one model behaves differently and what to change in the prompt.
2. **General techniques:** general principles, output and formatting, tool use, thinking, agentic systems and capability-specific tips.
3. **Migration considerations:** what to change in prompts written for earlier generations.

She should read her model's own prompting guide first and the general techniques after it. The migration part addresses her older prompts. API changes between models are covered separately, in the migration guides.